`auth.issuers` is the single sign-on setting of a self-hosted Claude Managed Agents server. It lists the OpenID Connect issuers whose tokens the server accepts. The setting has no default and no environment variable, so it goes only in the server's YAML settings file. Every entry in the list requires three fields: `name`, `issuer_url` and `audiences`. An entry also sets `roles`, `default_role`, or both.

```yaml
auth:
  issuers:
    - name: corp
      issuer_url: https://login.example.com
      audiences: [agents-server]
      roles:
        - group: platform-admins
          role: admin
```